`multiagent.multiagent_20261001.subagents.enabled.predefined_agents` is an Attributes List in the `anthropic_beta_agent` data source of the Anthropic Terraform provider. Its entries are the saved agents that a Claude Managed Agents agent can spawn as session threads. Each entry has two read-only fields, an `id` of type String and a `version` of type Number.

```
multiagent.multiagent_20261001.subagents.enabled.predefined_agents
  id      (String)
  version (Number)
```